**Designing a refund tool around one ID**

A refund tool can be guarded by giving it nothing to accept except the ID of the refund. The decision then rests on a lookup in application code: is there an approval for this refund? When the answer is no, the call gets a result carrying this field:

```json
{ "status": "failed" }
```

That field goes on the `tool_result` block that answers the call. The design is the `issue_refund` example for async tools, the Claude Messages API feature that lets Claude continue working while a slow call is pending.